**Starting a customer session with the Zoom Cobrowse SDK**

Two steps take a customer from an initialized page to a running Zoom Cobrowse session, as the Zoom plugin for Claude lays out in its Cobrowse SDK get-started guide. First, the page requests a JSON Web Token from a token server that the developer runs, since signing must stay server-side to protect the SDK Secret. Second, it hands that token, under the key `sdkToken`, to the session object obtained from `ZoomCobrowseSDK.init`. The method used is `session.start`.

```javascript
const { token } = await response.json();
session.start({ sdkToken: token });
```